Current Anthropic SDKs read `ANTHROPIC_PROFILE` strictly. The variable names a profile, such as a login saved by `ant auth login` in the Anthropic CLI, and a name that matches no existing profile produces an error with no fall-through. Two older release lines behave differently: the TypeScript SDK before 1.0 and the PHP SDK before 1.0 skip the nonexistent profile.